A treasurer for a small web3 team doesn't want just a file. She asks Claude Code which assets dominate last quarter's activity.

The tres-report-create skill for TRES Finance handles this in its optional Step 3, which downloads the report from the presigned URL and inspects it locally with pandas:

```python
import pandas as pd, requests
from io import BytesIO

resp = requests.get("<presigned_url>")
resp.raise_for_status()
df = pd.read_csv(BytesIO(resp.content))
print(df.shape, list(df.columns))
print(df.head())
print(df.dtypes)
```

Claude always starts with `df.head()` and `df.dtypes`, then runs the requested analysis with `groupby`, `value_counts`, `describe` or `pivot_table`. It formats money as `f"${value:,.2f}"` and summarizes large frames rather than dumping every row. For deeper guidance on a particular report, the skill points to the `tres-report-analyzer` skill.